**I merged tool lists from two plugins and added the wait tool for async calls. Now the request won't go through. What should I check first?**

Look for duplicate names. The Messages API returns the 400 error `Tool names must be unique` when two entries in `tools` share a name, which a merge can easily cause. Give each custom tool a name of its own.

Pay attention to the name `wait`. The wait tool always has that name, so if a plugin ships a custom tool called `wait`, the custom tool is the one to rename. Whenever you rename a tool in a conversation that's already under way, update its earlier calls in `messages` to the new name as well.